Every night, Kwame's script exports the contents of a large Claude API vault to a spreadsheet. He wrote a loop that repeats the same request several times, and each pass returns the identical first batch of credentials.

The beta List Credentials endpoint, `GET /v1/vaults/{vault_id}/credentials`, returns its first page whenever the optional `page` query parameter is absent, which explains the repetition. To move forward, the script reads the `next_page` string from one response and sends it as `page` in the following request. Here the shell variable `NEXT_PAGE` holds that value:

```bash
curl -G https://api.anthropic.com/v1/vaults/$VAULT_ID/credentials \
    --data-urlencode "page=$NEXT_PAGE" \
    -H 'anthropic-version: 2026-10-21' \
    -H 'anthropic-beta: managed-agents-2026-04-01' \
    -H "Authorization: Bearer $ANTHROPIC_API_KEY"
```

Kwame's first call omits `page`, each later call uses the token from the call before it, and the loop ends when `next_page` comes back null.